**Per-layer switches of the security-guidance plugin**

`ENABLE_PATTERN_RULES`, `ENABLE_STOP_REVIEW` and `ENABLE_COMMIT_REVIEW` are environment variables that each control one layer of the security-guidance plugin, which reviews Claude's code changes for vulnerabilities in Claude Code. Setting one to `0` turns off that layer and leaves the others running.

| Variable | Layer disabled |
| :- | :- |
| `ENABLE_PATTERN_RULES=0` | Per-edit pattern check |
| `ENABLE_STOP_REVIEW=0` | End-of-turn diff review |
| `ENABLE_COMMIT_REVIEW=0` | Commit and push review |